**Finishing a half-done key grant for Claude CMEK**

Suppose Anthropic's service account has been given `roles/cloudkms.cryptoKeyEncrypterDecrypter` on a Google Cloud KMS key and nothing else. The grant for Claude's customer-managed encryption keys (CMEK) is incomplete, because the Viewer role is needed as well. This gcloud CLI command adds it:

```bash
gcloud kms keys add-iam-policy-binding <your-key-name> \
  --project=<your-project-id> \
  --location=<region> \
  --keyring=<your-keyring-name> \
  --member="serviceAccount:anthropic-cmek-client-us@gcp-anthropic-cmek-clients.iam.gserviceaccount.com" \
  --role=roles/cloudkms.viewer
```

A full grant therefore consists of two `gcloud kms keys add-iam-policy-binding` calls, one per role.